# Worked example: negotiating webhook lifetimes with an MCP server

A long-lived tenant holds many webhook subscriptions on an MCP server that implements SEP-3415, the Events Extension (created 2026-10-05, status Final, preserved as the accepted design). Each is created with `events/subscribe` and lasts for a TTL that the client refreshes. The durations below are illustrative, not protocol values.

**Setup.** The tenant's callback is `https://hooks.example.com/mcp`. Plain `http` is not allowed: `https` is a MUST, because the event payloads and the subscribe request's `delivery.secret` would be exposed as cleartext otherwise.

**Case 1: a 24-hour suggestion, granted as 1 hour.** The server's grant is authoritative, so the client refreshes within the hour. Shortening is the normal direction.

**Case 2: a 24-hour suggestion, granted as 48 hours.** This goes against the SHOULD, which exists so that deliveries do not continue past the lifetime the client expects.

**Case 3: a 5-second suggestion against a 60-second server minimum.** Raising it to 60 seconds is permitted. Clamping up to a floor is the sole exception, and it protects the server from refresh storms.

**Case 4: `ttlMs: null`.** The server may grant no expiry. If it does, it has to keep durable state, collect subscriptions based on failures, and not count on receiving an unsubscribe. The option is explicit because a one-year TTL is practically unlimited anyway.

**Case 5: the client repeats a subscribe it is unsure went through.** No duplicate results. The tuple `(principal, delivery.url, name, arguments)` defines the subscription, with the principal being the authenticated caller, so the same request refers to the same subscription. The tenant never invents or stores an identifier of its own, and the server-derived `id` serves routing alone and is not a capability.